Devon, the IT administrator at a property management firm, approved mailbox permissions for Claude for Outlook. Microsoft then sent his browser to an Anthropic page showing one short message, and he wants to know what Microsoft handed over in that address.

The link he clicked is the Microsoft Graph consent link for the Claude Office add-ins, and it uses Microsoft's admin-consent endpoint. By Microsoft's specification, the redirect back to `pivot.claude.ai/auth/callback` carries only the outcome of the consent, in two values:

- `admin_consent`: a boolean
- `tenant`: the tenant ID

An access token or an authorization code is never part of this redirect. The callback page displays a confirmation message and nothing else, so Devon has nothing to copy from it. The Graph access token is obtained separately, on each user's machine.